**Q: Our CA certificate uploaded to the Claude Enterprise MCP tunnel with no errors. Can I mark certificate validation as done?**

Not yet. When you bring your own certificates to an MCP tunnel in Claude Enterprise, a clean upload of your certificate authority (CA) doesn't prove that it satisfies every one of Anthropic's requirements. An intermediate CA is the clearest example: it uploads without an error, and then each request fails when the tunnel has no other CA.

Two sets of requirements exist, one for the CA certificate and one for a server certificate that you issue yourself. Review the CA against its list, and also check any server certificate that you issue from that CA before you close the ticket.